Tomás looks after software for a regional theater company whose staff track rehearsals and props in Workiom. The stage manager has asked to add a Workiom extension to Claude, and Tomás wants to know what comes with it and which address it connects to.

The listing for the Workiom plugin in the Claude marketplace answers under "What's included", where it names two components. The first is called Workiom, and it connects to `mcp.workiom.com`. The second is called `workiom-vibe-apps`, and it generates Workiom "vibe apps", which are self-contained static web apps that run inside a Workiom tenant.

Tomás can therefore record two items for the plugin: a connector with the address `mcp.workiom.com`, and a component for generating apps. Together they make up a plugin that the listing describes as a way to build and publish vibe apps.